Investment funds claiming indirect access to Anthropic stock are known to Anthropic, and the company warns about them. Their marketing often sounds like this: "You can't invest in Anthropic directly, but invest with us and we'll get access for you." According to Anthropic, such funds are most likely relying on mechanisms that attempt to circumvent its transfer restrictions, the bylaw provisions that void any sale or transfer its Board of Directors has not approved.